**Q: Claude Code printed something about my conversation still being filed under the worktree or folder it left. How do I pick that conversation back up?**

Use the command Claude Code gave you. The message is `This conversation is still filed under the worktree or folder that it left`, and it means the conversation remains recorded under its earlier location, the worktree or folder it moved out of.

Claude Code prints a command along with that message. Run that printed command to resume the conversation. You don't need to work out the right invocation yourself, so copy the command from the output while it is on your screen.